**If I cancel my self-hosted Managed Agents worker in the middle of a session, does the session just get abandoned?**

That depends on whether the worker is canceled or killed. In Claude Managed Agents (beta), a self-hosted worker is the process on your own infrastructure that claims work items and runs a session's tool calls. When that worker is canceled while a session is running, it shuts the session down before it exits. This is the same shutdown it performs when you request a stop with `POST /v1/environments/{environment_id}/work/{work_id}/stop`.

A killed process behaves differently: it runs no teardown whatsoever. To get the orderly shutdown, arrange for SIGTERM and SIGINT to cancel the worker, stop it with SIGTERM, and let it finish before any hard kill arrives.